The launch is tomorrow, and Aisha, who leads infrastructure at a gaming studio, is tempted to bypass a failing test so Claude can start using her team's gateway. Her logs show the gateway answered 200 to both test requests.

She shouldn't bypass it. The connection check in Claude Tag's **Federated agent access** sends one token for her **Control subject**, which should get 2xx, and one token whose subject isn't her organization, which should get 401 or 403. A 2xx reply to that second token means the gateway's subject check is either absent or incorrect.

A gateway that might accept tokens for a subject outside the organization has to be fixed before it is connected, and **Skip the check** in the **Connect a gateway** dialog isn't meant for this case. Aisha needs to correct the subject check and run the connection check again.